**The `user.message` event type and its `content` array**

`user.message` is the type of event that carries a user's words into a Claude Managed Agents session. Its `content` is an array of blocks, each like `{"type": "text", "text": "..."}`. The event sits inside `{"events": [...]}` and is POSTed to the session's events path. Managed Agents is in beta, so the cURL request includes the `anthropic-beta` header:

```bash
curl -X POST https://api.anthropic.com/v1/sessions/$SESSION_ID/events \
  -H "Content-Type: application/json" \
  -H "x-api-key: $ANTHROPIC_API_KEY" \
  -H "anthropic-version: 2026-10-21" \
  -H "anthropic-beta: managed-agents-2026-04-01" \
  -d '{"events": [{"type": "user.message", "content": [{"type": "text", "text": "Review the auth module for security issues"}]}]}'
```